**How to write a model registry entry for Claude Mythos 5.1**

Teams that run several Claude models often keep one short record per model. These steps fill in such a record for Claude Mythos 5.1, which only organizations verified through Anthropic's verification programs can use. The YAML field names are the team's own, not Claude API parameters.

1. **Record the ID for your platform.** On the Claude API it is `claude-mythos-5-1`.
2. **Add base prices and their origin.** Input costs $10 and output $50 per million tokens, and the Batch API takes 50% off each. Link the Claude Platform Pricing page, since it is the complete price list for Claude and includes batch discounts.
3. **Add the lifecycle fields.** Claude Mythos 5.1 is Active (verification required) and will be retired no sooner than September 1, 2027. Write that date as an earliest date, not a scheduled one. The "Model deprecations" page shows status and retirement commitment for every Claude model, so all entries in the registry can share that link.
4. **Link the system card.** One card covers Claude Mythos 5.1 and Claude Fable 5.1 together, so an entry for Claude Fable 5.1 would use the same URL.

```yaml
name: Claude Mythos 5.1
claude_api_id: claude-mythos-5-1
input_usd_per_mtok: 10
output_usd_per_mtok: 50
batch_discount_percent: 50
status: Active (verification required)
earliest_retirement: 2027-09-01
links:
  pricing: https://platform.claude.com/docs/en/about-claude/pricing
  lifecycle: https://platform.claude.com/docs/en/about-claude/model-deprecations
  system_card: https://www.anthropic.com/claude-fable-5-1-mythos-5-1-system-card
```

A closing note in the entry can mention that Claude Mythos 5.2 is the current Mythos model.